**Q: I'm sending events to PagerDuty's Events API v2. Do I put my API token in the Authorization header as usual?**

No. According to the PagerDuty endpoint reference in the `pagerduty-api` skill, part of the pagerduty plugin in Anthropic's claude-tag-plugins repository, Events API v2 takes no `Authorization` header at all. Authentication comes from the `routing_key` field inside the JSON request body, which holds the integration key. The base URL for Events API v2 is `https://events.pagerduty.com`, so an alert event is posted to `https://events.pagerduty.com/v2/enqueue` with the key placed in the body:

```json
{
  "routing_key": "<32-hex-char integration key>",
  "event_action": "resolve",
  "dedup_key": "..."
}
```